Remote MCP servers, meaning Model Context Protocol servers that expose an HTTP endpoint, are one of two server kinds that Claude Managed Agents (beta) connects to. The other kind is the private MCP server, reached through MCP tunnels. As for transport, the server should support MCP's streamable HTTP. A server limited to SSE, a deprecated transport, still works thanks to an automatic fallback.